Fast mode in Claude Code is a research preview feature that Anthropic's Business Associate Agreement (BAA) does not cover, so protected health information (PHI) must stay out of it. In a Claude Enterprise organization with the HIPAA configuration, the setting that brings local Claude Code and Cowork sessions under the BAA, fast mode is off until an Owner turns it on in **Organization settings > Claude Code**. Applying the HIPAA configuration leaves that fast mode setting exactly as it was.